The MCP Governance Working Group is responsible for Decision Recording in the Model Context Protocol project. That work answers three questions: what counts as a project decision, who ratifies it, and how it is recorded. The recording spans meeting notes, GitHub Discussions, and the SEP record, where SEPs are the proposals that carry protocol changes and changes to governance processes.